# Self-test: install commands for Anthropic SDK tracing with OpenTelemetry

Each scenario describes an application that should trace its Anthropic SDK calls with OpenTelemetry. Work out the dependencies, then compare with the answer. A console exporter is an exporter that prints spans to the console.

**1. A C# project has neither the Anthropic SDK nor the OpenTelemetry SDK.**

It needs two NuGet-style `dotnet` commands, the second of which applies only because OpenTelemetry is missing:

```bash
dotnet add package Anthropic
dotnet add package OpenTelemetry.Exporter.Console
```

**2. A Ruby app's `Gemfile` already lists `anthropic`, and the app has no OpenTelemetry SDK.**

Run `bundle update anthropic`, then `bundle add opentelemetry-sdk`. The command `bundle add anthropic` is for a `Gemfile` that doesn't list the gem.

**3. A TypeScript service already uses the OpenTelemetry SDK.**

One command is enough:

```bash
npm install @anthropic-ai/sdk@latest
```

A service without the OpenTelemetry SDK would also run:

```bash
npm install @opentelemetry/api @opentelemetry/sdk-trace @opentelemetry/context-async-hooks @opentelemetry/core
```

**4. A Java project built with Maven declares an `anthropic-java` version below 3.27.0 and has no OpenTelemetry SDK.**

Raise the dependency to 3.27.0 or later:

```xml
<dependency>
    <groupId>com.anthropic</groupId>
    <artifactId>anthropic-java</artifactId>
    <version>3.27.0</version>
</dependency>
```

Then add `io.opentelemetry:opentelemetry-sdk` and `io.opentelemetry:opentelemetry-exporter-logging`, taking the latest version of both from Maven Central.

**5. The same Java project moves to Gradle. How is the Anthropic dependency written?**

```kotlin
implementation("com.anthropic:anthropic-java:3.27.0")
```